After lunch, a data analyst named Leila wants to pick up the morning's conversation about a reporting script. She runs `claude --resume`, chooses the conversation from the list, and lands back at her shell prompt with this:

```text
Couldn't resume the session.
Run claude --resume <session-id> to try again, or claude to start a new session.
```

Claude Code prints this when it can't read or process the saved transcript, the stored record of the session she selected in the `claude --resume` picker. It ends the process with exit code 1 on purpose, because the alternative is continuing with a partially loaded session. The second line gives her the retry command. Before v2.1.216, the same failure showed no message, and the picker sat on the `Resuming conversation…` spinner indefinitely.